`BetaMessageStream` is the object that each iteration returns when the beta tool runner streams in Claude's Python or TypeScript SDK. You can iterate it for events, and you can ask it for the accumulated message of that turn. The accessor is spelled differently in the two languages, and the TypeScript call is awaited.

```python
for message_stream in runner:
    print("message:", message_stream.get_final_message())
```

```typescript
for await (const messageStream of runner) {
  console.log("message:", await messageStream.finalMessage());
}
```

In both snippets `runner` is a tool runner created with streaming enabled.